**Auto mode on Bedrock, Vertex AI and Foundry (Claude Code 2.1.207)**

`CLAUDE_CODE_ENABLE_AUTO_MODE` was the opt-in that Claude Code needed before auto mode could be used on Bedrock, Vertex AI and Foundry. Claude Code 2.1.207, released July 11, 2026, removed that requirement on those three platforms, so auto mode became available there with no opt-in. The same release named `disableAutoMode` in settings as the way to switch auto mode off.